`HookMatcher` connects a callback to a tool in the Python Claude Agent SDK. It goes in the `hooks` dict of `ClaudeAgentOptions`, under the event name. The async callback takes three positional arguments. `input_data` is a HookInput dict with `tool_name`, `tool_input` and `hook_event_name`. `tool_use_id` is a `str | None` holding the ID of the tool call being intercepted. `context` is a HookContext reserved for future abort-signal support.

```python
from claude_agent_sdk import ClaudeAgentOptions, HookMatcher


async def audit_bash(input_data, tool_use_id, context):
    return {}  # no decision, normal permissions apply


options = ClaudeAgentOptions(
    hooks={"PreToolUse": [HookMatcher(matcher="Bash", hooks=[audit_bash])]},
)
```